Priya maintains a data pipeline for a market research firm. Every night it submits a large group of survey-coding requests to Claude, and once the results are in she wants a cleanup step that removes the finished job.

The Message Batches API, part of the Claude API, has an endpoint for this. She sends a DELETE request to the batch's own path:

```
DELETE /v1/messages/batches/{message_batch_id}
```

The path has one parameter, `message_batch_id`, a string that holds the ID of the Message Batch. For a batch with the ID `msgbatch_013Zva2CMHLNnXjNJJKqJ2EF`, the full path is `/v1/messages/batches/msgbatch_013Zva2CMHLNnXjNJJKqJ2EF`.

One condition shapes where the step goes in her pipeline: the Claude API only deletes batches that have finished processing. A batch that is still in progress has to be canceled before it can be deleted.